**`anthropic_api_key` in the Claude Code GitHub Action**

The `anthropic_api_key` input of `anthropics/claude-code-action@v1` is required when the run calls the Claude API:

```yaml
anthropic_api_key: ${{ secrets.ANTHROPIC_API_KEY }}
```

Two alternatives remove that requirement: `claude_code_oauth_token`, which comes from a Claude subscription, and workload identity federation, set up through a Claude Console service account so that no secret is stored. The key is not used with cloud providers. The inputs `use_bedrock`, `use_vertex` and `use_foundry` route the run through Amazon Bedrock, Google Cloud's Agent Platform or Microsoft Foundry, signing in with your cloud account.